At a manufacturing company, one administrator downloaded the Claude Desktop settings before lunch, edited them, and tried to upload them in the afternoon. Meanwhile a colleague had saved a change in the console, and the upload was rejected.

The Admin API protects the Enterprise Admin Console configuration this way. A write to `https://api.anthropic.com/v1/organizations/desktop_config` can carry `expected_version`, the `version` number that was read. If it is not the current version, the write returns `409`.

The remedy is to read the configuration again into `desktop-config.json`, rebuild the payload, and reapply the change:

```bash
jq -e 'select(.version != null) | {config, status, group_settings, expected_version: .version}' \
  desktop-config.json > update.json
```

He edits `update.json` and posts it again. Dropping `expected_version` would avoid the `409`, but then the last writer wins, and because a write replaces the whole document, his colleague's change would be overwritten.